**Write-only secret fields in Managed Agents vaults**

`token`, `access_token`, `refresh_token`, `client_secret` and `secret_value` are the secret fields that a developer supplies to credentials in a Claude Managed Agents vault, the store where Anthropic manages credentials on the developer's behalf. All five fields are write-only. The API accepts their values but never returns them in a response, so a stored secret cannot be read back through it.